**Why open a fresh shell just to start a test worker?**

*My terminal is already set up to talk to our self-hosted Claude Managed Agents quickstart stack. Starting the worker right there seems simpler. What's the harm?*

That terminal has `ANTHROPIC_API_KEY` set to your server API key, and a worker started in it would carry the key among its variables. Open a new shell where `ANTHROPIC_API_KEY` isn't set, run the three `export` lines that `cma-server-admin bootstrap` printed, and start the worker there.

A clean shell doesn't remove the whole risk. In a local experiment the agent gets an unrestricted shell that runs as you, so its commands can read everything that you can. On the machine that runs the quickstart stack, that includes the keys in `.env`. Prefer a disposable machine for the experiment.